**Who controls the inputs?**

In an ordinary API integration, the developer decides what the model sees. That control is lost once a model browses and operates software, since its inputs become the open internet and any application it happens to be navigating. Hidden text, doctored images, misleading interface elements or social engineering could appear in any page or screenshot and try to hijack the agent's behavior. Anthropic describes this attack surface as fundamentally different, and computer use agents as handling untrusted content by design, in "Best practices for computer and browser use with Claude" (May 13, 2026).